Searching the Claude Java SDK for a `Beta`-prefixed version of the batch params classes is the wrong approach, since those classes keep their ordinary names on the beta path. Code that calls `client.beta().messages().batches()` to run a Message Batch (Messages API requests processed asynchronously) with a beta feature still writes `BatchCreateParams` and `BatchResultsParams`. What differs is where they come from: the package `com.anthropic.models.beta.messages.batches`.

```java
// non-beta path
import com.anthropic.models.messages.batches.BatchCreateParams;

// beta path (use this import instead)
import com.anthropic.models.beta.messages.batches.BatchCreateParams;
```